A product owner at a small nonprofit doesn't write code, yet he has to approve what a coding agent will work from. He asks what format would let both of them use one document. Anthropic's AI-native SDLC playbook, a guide to the software development lifecycle (SDLC), picks Markdown. In the playbook every stage ends by committing an artifact to version control for the next stage to read. For the early stages, `.md` files are the predominant artifact, and the stated reason is that a product owner and an agent can both read and act on the same file. Examples of such files are `intent.md` and `spec.md`. The format changes later in the lifecycle: from the Build stage onward, the artifact is code and its records, such as the diff with its tests and the PR with its review findings.